**What a later date from Anthropic changes for a ZDR offer**

When Anthropic gives your company a later date for one model, that date becomes your deadline for that model alone. It may not postpone accepting the Platform Zero Data Retention terms, which can be needed sooner. Without such a date, the default on Claude Platform holds: finish the work first, and only then offer zero data retention (ZDR) to a customer on the covered models. The work in question is the end-customer ZDR eligibility check.